Threshold compaction blocks, which come from the Claude API's own compaction, reset part of the preserved-thinking check that models such as Claude Mythos 5.1 apply to replayed `thinking` blocks. The check on `messages` restarts at such a block, so messages before the last one in the conversation are not compared. `prefix_diff.py`, the Python script that diffs consecutive captured requests, applies the same starting point and says in its output when it compared from one.